**Skill `name` and `.claude/skills`: two skill changes in 0.20.0**

Skill `name` values and the `.claude/skills` directory both took on new importance in version 0.20.0 of self-hosted Claude Managed Agents. Session creation began to fail when an agent and its subagents held two different skills with the same `name`, and the fix is to rename or remove one. That release also started telling agents to follow the skills in a Git repository's `.claude/skills`, so check who can commit to any repository that your sessions use.